A plumbing contractor opens his business briefing and finds nothing about cash. He assumes his accounting software got disconnected and spends ten minutes logging back in, only to learn it was connected all along. The business-pulse skill, part of Anthropic's small-business plugin, describes this trap in its `gotchas.md` file. According to that file, QuickBooks can return empty results, a sync-in-progress state, or an auth error without throwing a hard exception. If Claude treats that silence as "no data," the pulse (the skill's business briefing) skips the Cash section entirely without telling the owner. The owner then assumes the business has no QuickBooks data and may waste time reconnecting an account that was only in a transient state.